Dmitri operates the machines that run his company's Claude sessions in-house. One repository defines its own search helper under the same name as a stock one, with a short tool list and a cap on turns. After an upgrade, those restrictions seem to have vanished.

This is a breaking change to the self-hosted runner in Claude Code 2.1.349. It affects sessions without workspace trust, meaning the workspace has not been marked as trusted. Such sessions ignore a repository's agent when it is named like a built-in one, such as `Explore`. The agent's tool limits and turn limits are ignored along with it. Dmitri's repository called its agent `Explore`, which matches the built-in name. The fix is to rename it, and he should check his other repositories for agents that share a name with a built-in agent.